For an hour, Dmitri talked through a flaky checkout bug with Claude Code. Then he asked it to bring in helpers. The helpers followed his project's conventions well, yet they knew nothing about the suspects he had already ruled out.

This is how Claude Code agent teams behave. The feature is experimental and requires `CLAUDE_CODE_EXPERIMENTAL_AGENT_TEAMS=1`. The session Dmitri chatted with is the lead, and each helper is a teammate with a context window of its own. On spawning, a teammate loads the project context that any regular session would: CLAUDE.md, MCP servers, and skills. It also gets the spawn prompt, the instructions the lead hands it. The lead's conversation history stays behind.

To fix this, Dmitri puts his conclusions into the spawn prompt, for example by telling the lead to state that the cache layer and the retry logic are already cleared.